An IT administrator named Grace manages credentials for a logistics firm's Claude organization. A colleague asks her for a key so that his script can report the firm's conclusions on messages that Anthropic flagged for review. Grace needs to know what kind of key to hand over and which permission it should carry.

The script will call Respond to Review Case, a beta endpoint of the Claude API at `POST /v1/compliance/review/cases/{case_id}/respond`. It closes a compliance review case, meaning a record of flagged messages sent to the organization. An Admin API key with the `write:compliance_review_cases` scope can call this endpoint, so that is what Grace provides. The script passes the key as a bearer token:

```bash
-H "Authorization: Bearer $ANTHROPIC_API_KEY"
```

Whoever holds the key can take a permanent action, since a case that has been closed by a response can't be reopened.